The last screen of the Linked billing approval page is a review step. Linked billing, a Claude API beta, lets a customer's Claude organization pay for a developer's app's usage. On this screen the person looks over what the app can do, including the monthly spend cap, and clicks **Link and authorize**. The browser then goes back to the developer's app, and Anthropic shows no confirmation screen in between.